Retrieve a Telemetry Destination is an organization endpoint of the Claude API, called as `GET /v1/organizations/telemetry_destinations/{destination_id}`. It reads back a single telemetry destination, meaning an OpenTelemetry (OTLP/HTTP) endpoint that receives exported spans. The response covers three things about that destination: how it is configured, what state it is in, and the results of its most recent deliveries.

```
GET /v1/organizations/telemetry_destinations/{destination_id}
```